Claude for Education, Anthropic's commercial product for university partnerships, has three capabilities disabled by default. They are Primary Owner Data Exports, the Audit Log and Thumbs Feedback. The Primary Owner in the first name is the role that the university designates to manage accounts and their data. These defaults reflect Anthropic's standard approach to Claude for Education.